**`stop_reason: "refusal"` and the measurement steps for Claude Sonnet 5.6**

`stop_reason: "refusal"` marks a request that Claude Sonnet 5.6's safety classifiers declined; check for it before reading content. Every migration should handle refusals in all categories and configure fallback. Server-side default fallback, in beta on platforms that support it, needs the `server-side-fallback-2026-07-01` beta header and this field:

```json
{"fallbacks": "default"}
```

From any starting model, also compare token usage on a few whole requests, try several effort levels before setting one, measure cost, and review your prompts.